**Decision guide: which scope for an MCP server in Claude Code?**

The scope of an MCP (Model Context Protocol) server decides who gets its tools and in which projects. You set it with the `--scope` option of `claude mcp add`. Answer these questions before running the command.

| Your situation | Scope | File that holds the entry |
|---|---|---|
| Only you need the tools, in a single project | `local` (the default) | `~/.claude.json`, under that project's path |
| Only you need the tools, in all your projects | `user` | `~/.claude.json` |
| Everyone who clones the project needs the tools | `project` | `.mcp.json` in the project's root folder |

A developer who wants a help article search server everywhere she works, and whose teammates won't use it, picks `user`. A team that wants room booking tools in the repository where the server's code lives picks `project`.

**What if I chose wrong?** A scope can't be changed on an existing entry. Remove the server, then add it again with the scope you want. For a server named `rooms` that was saved at user scope, the removal is:

```bash
claude mcp remove rooms --scope user
```

**What if the same name exists at two scopes?** Claude Code uses a single entry and picks it in the order local, project, user. A local `rooms` entry beats the team's project entry, and the project entry beats your user entry. One condition applies in interactive sessions, where Claude Code asks you to approve a project's server before starting it: the project entry wins over the user entry only after you approve it. Before approval, Claude Code keeps using your user entry.